**Q: My Claude Code plugin declares its skill with `"./"`. Am I right that the skill is invoked by its frontmatter name rather than by the folder name?**

You are right for Claude Code 2.1.94 and later. The rule applies to plugin skills declared like this:

```json
"skills": ["./"]
```

Since 2.1.94, such a skill uses the `name` field in its frontmatter, the metadata at the top of the skill's file, as its invocation name. Before that change the directory basename was used, meaning the last part of the directory's path. The result is a stable name across install methods.